Two site reliability engineers try to start Remote Control in Claude Code, and both are refused. One sees a single sentence; the other sees a longer message:

```text
Remote Control is only available when using Claude via api.anthropic.com. CLAUDE_CODE_USE_BEDROCK is set, so this session is using Amazon Bedrock — unset it (or run in a shell without it) to use Remote Control.
```

The underlying rule is the same for both. Remote Control requires a session that talks to the Anthropic API directly, and theirs are routed somewhere else.

The difference in wording comes from the version. The second sentence explains what routed the session away from the Anthropic API, and before v2.1.219 the message was the first sentence alone. The engineer with the short message is on an older release, which doesn't name the cause for him.